A deal team needs to see which extracted answers a human has actually checked. For that purpose, every data column in the review spreadsheet is accompanied by a `Verified` column that starts blank and is filled in by the reviewer. The workbook also documents itself, because the column definitions are included on a sheet named `_schema`. Both elements are required by the output step of `/tabular-review`, a document review skill in the corporate-legal plugin of the anthropics/claude-for-legal repository.